**Terraform manages everything in our Google Cloud project. Before I go hunting for a Google-side setting that points Enterprise Frontier Safeguards at our storage, is there one?**

The setting lives on Anthropic's side. For Enterprise Frontier Safeguards (EFS, in beta) on Google Cloud's Agent Platform, a project's Cloud Storage buckets and its optional Cloud KMS keys are set with the data controls API. That API is also in beta, and you call it on the Claude API, not on Agent Platform.

Setting a bucket does not activate it. EFS leaves the bucket unused until you opt the project in, and the setup guide from your Anthropic account team describes that step along with the requirements for calling the API, which include Anthropic's approval.